**Why a Cowork task might fail to reach an older server**

A server that offers nothing beyond finite field Diffie-Hellman key exchange or DSA keys uses outdated encryption, and it can become unreachable from a Cowork task. Claude executes a local task's shell commands inside a virtual machine, and from January 4, 2027 onward, connections from those commands to such a server might not succeed. PostgreSQL clients can behave differently and might fall back to an unencrypted connection. This behavior is Cowork's limit on servers with outdated encryption.